**Where does my plugin need to be hosted for Anthropic's directory?**

*Our team keeps the plugin in a private repo right now. Where does the directory pull it from, and can it stay private?*

Anthropic's directory reads plugins from repositories on github.com, so the plugin folder has to be pushed to a GitHub repository. It can't stay private if you want it listed: the repository must be public before the listing goes live.

A simple route is to create an empty repository on github.com for the plugin, then commit and push the folder's contents to it. Before you do, confirm that `.mcp.json` holds no API keys or other secrets, because every person who installs the plugin receives its files.